An NDA review Project in Claude, used for checking non-disclosure agreements against a firm's standards, takes four steps to set up:

1. Create a new Project in Claude.
2. Upload the standards guide, the document describing the firm's review approach, to Project knowledge.
3. Paste the project instructions into the custom instructions field.
4. Optionally add the firm's standard mutual NDA template for comparison reference.

After setup, each review references the standards automatically.